Two common needs for a TypeScript Agent SDK subagent are capping how long it works and keeping it from blocking when invoked. The cap is measured in agentic turns, meaning API round-trips, and the agent stops once it reaches the limit given in `maxTurns`. Running it as a non-blocking background task is switched on with the boolean `background`. Both settings live on `AgentDefinition`, the type for subagents defined in code, and neither is required.

```typescript
const agent: AgentDefinition = {
  description: "Use for log analysis",
  prompt: "You analyze logs.",
  background: true,
  maxTurns: 5
};
```